**Q: When a shell command prints a huge amount of text, doesn't Claude Code just chop off the excess, so the rest is lost?**

Not since version 2.1.2. That Claude Code release changed large bash command outputs so that they are saved to disk instead of truncated, which lets Claude read the full content. The changelog lists a matching change for large tool outputs generally: from 2.1.2 they are persisted to disk instead of truncated, and the full output is accessible through file references. Truncation describes how these large outputs were handled before 2.1.2.